**A configuration that leaves both Claude Desktop sandboxes off**

Code sessions in Claude Desktop can end up with no network sandbox and no filesystem sandbox purely because of configuration, even on macOS, where both would otherwise apply to shell commands. One combination with this effect pairs a wildcard with a missing setting. The wildcard is a `*` among the entries of `allowedEgressHosts`, and the missing setting is `allowedWorkspaceFolders`, left unset. With that pair in place, Claude Desktop starts neither of the two sandboxes.